**Decision guide: choosing vault IAM actions on Claude Platform on AWS**

A vault on Claude Platform on AWS holds credentials, which are addressed under `/v1/vaults/{id}/credentials`. Six AWS IAM actions in the `aws-external-anthropic` namespace cover the vault routes. Pick them by what the principal has to do.

**It needs to discover vaults.** Grant `ListVaults`, which authorizes `GET /v1/vaults`.

**It needs to inspect a vault or its credentials.** Grant `GetVault`. The action covers `GET /v1/vaults/{id}`, `GET /v1/vaults/{id}/credentials`, and `GET /v1/vaults/{id}/credentials/{id}`. Secret fields on credentials are write-only, so `GetVault` never returns them.

**It needs to make a new vault.** Grant `CreateVault` for `POST /v1/vaults`. Adding credentials to that vault is a different permission.

**It needs to manage credentials.** Grant `UpdateVault`. Besides editing the vault with `POST /v1/vaults/{id}`, this action owns all four credential writes:

```text
POST   /v1/vaults/{id}/credentials                 create
POST   /v1/vaults/{id}/credentials/{id}            update
POST   /v1/vaults/{id}/credentials/{id}/archive    archive
DELETE /v1/vaults/{id}/credentials/{id}            delete
```

**It needs to retire a whole vault.** `ArchiveVault` authorizes `POST /v1/vaults/{id}/archive`, and `DeleteVault` authorizes `DELETE /v1/vaults/{id}`. Neither governs the individual credential routes.

**It must not write at all.** Deny `CreateVault`, `UpdateVault`, `ArchiveVault`, and `DeleteVault` together. A deny on `Create*`, `Delete*`, or `Archive*` is insufficient, because creating, deleting, and archiving credentials remain allowed through `UpdateVault`.